Dock workers at a warehouse photograph dented pallets with handheld scanners. The .jpg files land in a folder on a local server and have no web address, so the developer of the damage-report tool considers setting up image hosting just to show them to Claude.

Hosting is unnecessary. The Claude Messages API accepts a picture's bytes inside the request itself through the `base64` source type. The image block's `source` object then carries three fields: `type` set to `"base64"`, `media_type` naming the format, and `data` holding the base64-encoded string. For a .jpg file the media type is `image/jpeg`. In Python:

```python
photo_block = {
    "type": "image",
    "source": {
        "type": "base64",
        "media_type": "image/jpeg",
        "data": image_data,  # base64-encoded string
    },
}
```

A PNG, GIF or WebP photo would use `image/png`, `image/gif` or `image/webp` instead. The block goes into the user message's `content` list next to a `text` block with the question.